Engineers at a chip design firm run Claude Desktop on Linux workstations behind a proxy. Their IT lead configures the app from the Enterprise Admin Console and keeps only the network proxy keys in the managed profile, `/etc/claude-desktop/managed-settings.json`. She wants a relaunch window other than one day, and she plans to add a single line to that file.

She needs two keys. A device whose managed profile holds only proxy keys ignores the console's `relaunchEnforcementHours` and uses the default of 24 hours. To get a different value through the profile, she sets `relaunchEnforcementHours` and `configRecheckIntervalMinutes` together in it. If she would rather manage both from the console, the alternative is adding `forceLoginOrgUUID` to the profile, which also restricts sign-in on the device to her organization.